The script ran cleanly in a museum's IT office, the collections database key was stored, and yet curators in the exhibits channel still can't get Claude to use it. The developer goes back over what the setup requires.

Managing credentials in a Claude Tag Bundle through the Claude Tag API (beta, Claude Enterprise organizations only) takes three things beyond the API's general prerequisites:

1. **Scopes.** The Enterprise Admin API key in `ANTHROPIC_API_KEY` needs `read:claude_tag` to read credentials and `write:claude_tag` to make changes.
2. **A Bundle ID.** Find the Bundle to get its ID, which starts with `capp_`.
3. **An attachment.** The Bundle must be attached to each Slack channel or workspace where Claude should use its credentials.

The third item is the one to check here. If the Bundle isn't attached to the exhibits channel or its workspace, attach it.